Blueprint sets on a construction bidding portal are big. When your estimating agent clicks one, the click finishes long before the file does, and Claude has moved on to capturing the screen by the time it lands. How do you connect the two moments?

With the browser use tool (`browser_toolset_20260801`) on the Messages API, downloads are asynchronous and may stretch over several tool results. You link them with a `download_id`, a non-empty string your application assigns. In the `state_changes` of the `browser_state` block (the structured report attached to a result), put this on the click or navigation that began the transfer:

```json
{ "type": "download_started", "download_id": "dl-1", "url": "https://example.com/plans.pdf" }
```

Later, attach a `download_completed` entry with the same `"dl-1"` to whichever call is running when the file finishes. That call can be unrelated, such as a `screenshot`.